The poll lease key in SEP-3415 (MCP Events Extension, non-normative SDK guidance, created 2026-10-05) is `(principal-or-null, eventName, canonicalHash(arguments))`. The server SDK uses it to identify a poll subscription, which it treats as a lease that later polls renew, and to decide when the `on_subscribe` and `on_unsubscribe` hooks fire. On unauthenticated servers, all callers share one lease per `(name, arguments)`.